**Terse question: Claude Tag Bundle credential errors. Which codes aren't 400?**

Three of them, in the Claude Tag API (beta, Claude Enterprise organizations only):

- `credential_already_exists`, status `409`: another credential in the Bundle has the same `allowed_hosts` and `path_prefixes`.
- `credential_host_in_use`, status `409`: a read-only credential in the Bundle covers one of the hosts in your request.
- `create_outcome_unknown`, status `503`: the API couldn't confirm that it added the credential. Send the request again, which adds no duplicate.

Every other error code for a request that changes a Bundle's credentials, such as `credential_auth_required` or `credential_read_only`, has status `400`. The code itself is in `error.details.error_code`, and both `409` responses give the other credential's ID in `error.details.credential_id`.